**No second tunnel was involved in our Claude Enterprise MCP tunnel domain mix-up, so I can skip token revocation entirely, right?**

No, one revocation step applies every time you correct an MCP tunnel domain or ID. Any setup token you obtained for the correct tunnel has to be revoked, unless it already is. An Owner or Primary Owner does this in claude.ai: they open the tunnel's page from **Organization settings > Tunnels** and revoke each such token under **Setup tokens**.

What you can skip without a second tunnel is the comparison of certificate authority fingerprints and the revocation of credentials on the wrong tunnel's page. If your tunnel is a research preview one, this procedure holds only on release 3.0.0 or later.